`FIRST=$(ant beta:agents list --transform id -r --max-items 1)` stores a single agent ID in a shell variable, using Anthropic's `ant` CLI against Claude Managed Agents (beta). That variable then feeds a second command that shows the agent's version history:

```sh
FIRST=$(ant beta:agents list --transform id -r --max-items 1)
ant beta:agents:versions list --agent-id "$FIRST" --transform '{version,created_at}' --format jsonl
```

The `--transform '{version,created_at}'` expression keeps two fields of each version, and `--format jsonl` prints them as JSON lines.